**Q: What's the best wording to get Claude Sonnet 5.5 to spend less time reasoning? I've always fixed model behavior through the system prompt.**

For this particular behavior, no wording is dependable. A system prompt instruction asking Claude Sonnet 5.5 to think less doesn't reliably reduce its thinking.

Use the effort level instead. Effort is the main control for how much the model thinks, and lowering it gives you less thinking. If you haven't set it, you are at `high`, the default on the Claude API, so `medium` or `low` is the next step down. Effort also affects quality, latency, and cost, so check the lower level against your own evals before you keep it.